**When an Inference hooks test would be sent unsigned**

An organization with no signing secret has nothing to sign the Inference hooks test request with, and the AI security server depends on that secret for verifying the signatures on what it receives. Creating one takes a click on **Generate secret**, located under **Request signing**, after which the test can be repeated. Claude Enterprise users recognize this situation by the **Test connection** result that reads "Signing secret required".